**The `desktop` key in a Claude apps gateway policy**

The `desktop` block in a gateway policy lets Claude Desktop fetch its bootstrap configuration from the `/user/bootstrap` route of a Claude apps gateway. If the policy matching a user carries no `desktop` key, or if no policy matches the user at all, the route returns 404 and Claude Desktop reports that the fetch failed. Put the block in the matching policy or in the `match: {}` base layer. It can be empty:

```yaml
desktop: {}
```